Key Details, Suggested Initial Response and Internal Notes are three sections of the output template in the ticket-triage skill of Anthropic's customer-support plugin. Key Details lists the customer, the impact, workaround status (available, not available or unknown), related tickets and known-issue status. The Suggested Initial Response is a draft that acknowledges the issue, sets expectations and provides a workaround if one is available. Internal Notes hold extra context for the agent, reproduction hints when the ticket is a bug, and escalation triggers to watch for.